A game studio's build engineer, Tomas, maintains an in-house Model Context Protocol (MCP) server. His first draft broadcasts every change to every connected client, on the theory that clients can ignore what they don't want. Under MCP version 2026-07-28, that design breaks the rules of the `subscriptions/listen` stream, the long-lived channel a client opens to receive notifications outside a specific request.

Each notification type on that stream is opt-in. The client states what it wants in the request's `notifications` filter, and the server MUST NOT send types the client has not explicitly requested. Suppose a client sends:

```json
"notifications": { "toolsListChanged": true }
```

Tomas's server may then deliver `notifications/tools/list_changed` on that stream. It must not send `notifications/prompts/list_changed` or `notifications/resources/list_changed` there, since neither was requested. His fix is to check each stream's filter before sending.